Tomás is a market analyst with no codebase. Over the next months he needs competitor summaries, a few written briefs and some small scripts that crunch numbers, and he assumed Claude's coordinated, parallel work was only for people with GitHub code.

A project in Claude Code fits him anyway. Projects, in public beta on Pro, Max, Ultra, Team, and Enterprise plans, give him one ongoing conversation in which Claude starts a thread per task, and a project needs no repository at all. Its cloud threads can research, write documents, and write and run code in their own sandbox. They deliver their files to the project's **Context** tab, which is where Tomás collects his briefs.

Should a later task call for code from a repository, any cloud thread in the project can still add that repository to itself.